The `mcp-tunnel` Secret supplies both files for the Helm check when a Claude Enterprise MCP tunnel switches to a certificate authority (CA) that setup added. These commands decode `ca.crt` and `tls.crt`, verify them with OpenSSL 3, and restart the deployment only when verification passes. Substitute your install name if it differs. Research preview tunnels need release 3.0.0 or later.

```bash
kubectl -n mcp-tunnel get secret mcp-tunnel -o jsonpath='{.data.ca\.crt}' | base64 -d > ca.crt
kubectl -n mcp-tunnel get secret mcp-tunnel -o jsonpath='{.data.tls\.crt}' | base64 -d |
  openssl verify -no-CApath -no-CAstore -CAfile ca.crt &&
  kubectl -n mcp-tunnel rollout restart deployment/mcp-tunnel &&
  kubectl -n mcp-tunnel rollout status deployment/mcp-tunnel
```